`evaluate_retrieval` and `evaluate_end_to_end` are the two Python evaluation functions in the Claude Cookbook's retrieval augmented generation (RAG) guide (July 2024). `evaluate_retrieval` scores the retrieval step. It returns average precision, average recall, average Mean Reciprocal Rank (MRR) and F1, followed by per-question lists of precisions, recalls and MRRs. `evaluate_end_to_end` scores the final answers and returns an overall accuracy with per-question results.

```python
avg_precision, avg_recall, avg_mrr, f1, precisions, recalls, mrrs = evaluate_retrieval(
    retrieve_advanced, eval_data, level_three_db
)
e2e_accuracy, e2e_results = evaluate_end_to_end(answer_query_advanced, level_two_db, eval_data)
```